Taking a plant from nothing to a saved profile takes twelve steps. Systems are named and connectors tested first; documents are dropped in bulk second; each exported or dropped file is confirmed individually third; and fourth, a time interview checks one shared event for clock skew. Five steps follow on vocabulary, sites, capability and machining data, standards and templates. The tenth puts internal-only commercial rates forward once for approval, the eleventh writes the approved profile, renders its config page and lists gaps, and the last covers connector options for unsupported systems. This sequence is the `onboarding` skill in Claude for Manufacturing.